**Finding text inside edits and written files in a Claude Code session**

To locate a string that appeared in one of Claude's edits, or in a file that Claude wrote, a Claude Code user can search the transcript. A function name that shows up only within an edit is an example of such text. Matching inside edits and written files came to transcript search with Claude Code 2.1.327 on November 17, 2026.